**Internal sources for your column of the matrix**

Internal sources, such as your docs and Figma, are what your own column should rest on when Claude Cowork builds a feature and positioning matrix for a competitive teardown. Pointing Claude to "our docs and Figma" means the column reflects what you have actually built and designed. Your website is the wrong basis, because it carries what marketing says.